**How do I check how much context my Claude Code plugin takes up?**

Use `claude plugin details` followed by the plugin's name. Run it in your shell, because it is not a command for the prompt of a running Claude Code session. For an installed plugin called `formatter`:

```bash
claude plugin details formatter
```

The plugin must be loaded for the command to read it. It counts as loaded when it is installed, when it sits in a skills directory, or when you pass it with `--plugin-dir` in the same command. That last form suits a plugin that you have in a local folder:

```bash
claude --plugin-dir ./formatter plugin details formatter
```

The report shows what the plugin adds to Claude's context.